`'bash' is not recognized as the name of a cmdlet` is an install error for Claude Code that points to the wrong operating system's command. It means the macOS/Linux installer, which pipes a downloaded script to `bash`, was run on Windows. To get Claude Code installed, replace that command with the PowerShell installer:

```powershell
irm https://claude.ai/install.ps1 | iex
```

Afterward, open a new terminal and run `claude --version` to check that a version number prints.